Dana runs the build platform at a logistics company, and developers keep messaging her that their cloud coding sessions never start. Her provisioning script writes failures to a file on a server that only she checks.

Claude Code self-hosted environments (public beta, Team and Enterprise plans) already surface these errors. With on-demand runners, an orchestrator process runs her `spawn-runner` hook to boot one runner per queued session. After a hook failure, a session that is backing off shows **Queued** in the environment's **Activity** tab, and a blocked session shows **Failed**. Expanding the session in either state reveals the spawn error, which is the last 512 characters of the hook's stderr. Dana should end each failure path with a short, actionable message on stderr that contains no secrets:

```bash
echo "Job not created: namespace quota is full, raise the quota" >&2
exit 1
```